**Decision guide: the lightest way to try Claude in Microsoft Foundry**

Suppose a developer wants to send a few test requests to Claude in Microsoft Foundry before committing to a programming language. How much has to be set up?

**Needed regardless of the tool**

- An active Azure subscription.
- Access to the Foundry portal, https://ai.azure.com/.
- An Azure role-based access control (RBAC) role on the Foundry resource. **Foundry User** and **Cognitive Services User** are two roles that qualify.

**Choosing how to send requests**

| Situation | Tool |
| --- | --- |
| No language chosen yet | Direct HTTP requests, for example with cURL |
| Working from a terminal with Anthropic's command-line tool | The `ant` CLI |
| Building an application | An Anthropic client SDK, which supports Foundry through a platform-specific package or client class |

An SDK is one route among three, so a first experiment does not require installing one. If the point of the trial is long inputs, the 1M-token context window is one of the features that Foundry makes available.

**Deciding on the Azure CLI**

The Azure CLI and the `ant` CLI are different programs. The Azure CLI is optional, and its role here is to issue Microsoft Entra ID tokens for authentication:

```bash
az account get-access-token
```

Install it when tokens should come from the command line. One SDK setup depends on it: Ruby's Entra ID authentication hands the client a token provider, and the provider Anthropic documents for Ruby gets its tokens from the Azure CLI. A developer who plans to use that provider must have the Azure CLI installed.